**Q: Before I spend a sprint on this, how can I tell whether my app is the kind that gains from prompt caching on Claude?**

Check whether your requests resemble one of the four workloads where Claude's prompt caching is especially useful:

- Prompts that contain many examples
- Large amounts of context or background information
- Repetitive tasks with consistent instructions
- Long multi-turn conversations

What these share is a consistent opening portion, the prefix, that recurs across requests. Prompt caching lets the API resume from that cached prefix, which lowers cost and latency. A pipeline that tags product reviews under one fixed set of instructions matches the third case, and a tool that answers questions about a lengthy rulebook matches the second.